**Gerrit change lookup in Claude Desktop Code tab sessions**

Finding the open Gerrit change for the current commit is something Claude Code does in one session type, the Code tab in Claude Desktop. The checkout must be trusted and its `origin` must be on `googlesource.com`; Gerrit servers elsewhere are never contacted. Each start or resume sends one anonymous query, keyed on the `Change-Id` of HEAD, to the origin host's `-review` server. Setting `CLAUDE_CODE_DISABLE_NONESSENTIAL_TRAFFIC` turns this optional query off. To permit it instead, allowlist `*-review.googlesource.com`.